**Q: LetsFG isn't limited to English, right? My parents would want to search in Polish.**

Right, it isn't English-only. The LetsFG flight and hotel booking plugin in the Claude marketplace works in 15 languages, according to its listing. The listing illustrates this with four short phrases for cheap flights: "tanie loty," "vuelos baratos," "günstige Flüge" and "vols pas chers," which are Polish, Spanish, German and French. Polish therefore appears among the examples LetsFG gives. The listing states the total of 15 but does not name every language in that set.